**Q: I've run plenty of deals and I'm wary of automation here. Doesn't the deal-team-summary skill end up judging materiality itself and sending the brief around?**

It does neither. The deal-team-summary skill in Anthropic's corporate-legal plugin (anthropics/claude-for-legal) states three things it does not do. First, it doesn't make the materiality call; it reports the calls that were made at extraction time, when the diligence findings were produced. Second, it doesn't decide what the deal team does about a finding; it surfaces the decision for the people who own it. Third, it doesn't distribute the brief. In the skill's words, it "drafts it, human sends." Its role is limited to compressing existing findings into a draft briefing.